Before moving her bundled helpdesk app to a leaner import path, Sofia lists what it uses from the TypeScript Agent SDK: it runs queries, defines custom tools, deletes old sessions and catches aborted requests. She needs to know whether all of that survives the move.

It does. The `/core` entry, `@anthropic-ai/claude-agent-sdk/core`, is meant for applications that bundle the SDK with their own dependencies, and it requires SDK v0.3.282 or later. It exports the same `query()`, `startup()`, `tool()`, `createSdkMcpServer()`, `resolveSettings()` and `matchDeniedModels()` functions as the root entry. It also exports the functions that rename, tag, archive and delete sessions, the `AbortError` class, the runtime constants and every type.

```typescript
import { query, tool, createSdkMcpServer, AbortError } from "@anthropic-ai/claude-agent-sdk/core";
```

Not every root export is there: `getSessionMessages()` and `InMemorySessionStore`, for example, are excluded. Sofia's app uses neither of them.